A freshness value that fails to fit its permitted format never takes effect: it is replaced with `unknown` and reported to the user as a finding when the skill is installed. The reason is that text in a skill's `SKILL.md` frontmatter comes from an outside publisher and is handled purely as data, never followed as a command. This strict validation of fields such as `last_verified` and `freshness_window` is how legal-builder-hub, a plugin in Anthropic's claude-for-legal repository, reads community skills.